Real samples of the work, the templates actually in use and earlier outputs are what a user should point Claude toward, along with answers that are as specific as possible. Claude asks about four topics: the job to be done, the moment the playbook should trigger, the look of good output, and the resources to draw on. This question-and-answer exchange is how Claude helps build a skill, the reusable playbook folder used in Claude Cowork.